**My Claude knowledge graph demo looks fine by eye. How do I improve it systematically before production?**

Use the evaluation harness in the `evaluation/` directory of the Claude Cookbook knowledge graph guide as a feedback loop. Change the extraction prompt, rerun the scorer, and watch how F1 moves. F1 combines precision and recall measured against a hand-labeled gold set, so each prompt edit gets a number attached. Run the standalone Python scorer from the repo root:

```
uv run python capabilities/knowledge_graph/evaluation/eval_extraction.py
```

The script scores relations as well as entities. It matches relations on (source, target) pairs and ignores predicate wording, so treat its relation recall as an upper bound.